**My understanding is that the Anthropic speaker in the Asana agents webinar only discusses Asana's deployment. Is that right?**

No, his scope is wider than one company. In "How Anthropic and Asana transform work at scale with AI agents," Janak Sevak of Applied AI at Anthropic presents patterns drawn from numerous customer implementations. Asana's story belongs to the other speaker, Tony Chang, AI Studio Product Lead at Asana, who talks before Sevak does. After the two presentations, the session concludes with a Q&A in which both speakers take questions about implementing AI agents at scale. The webinar's description bills that Q&A as live, and the webinar is listed on claude.com as on demand.